**Q: Our trial runner for Claude Code's self-hosted environments works. What changes when we go to production, and do we have to design the container setup from scratch?**

Production deployment of a self-hosted environment (public beta on Team and Enterprise plans, off by default) covers three areas: security hardening, network egress configuration, and git credentials.

On egress, the runner, meaning the program on your hosts that executes sessions, polls `api.anthropic.com` over outbound HTTPS. No inbound connectivity from Anthropic is required. On git, the runner clones from and pushes to your git host over HTTPS or SSH with credentials your deployment provides.

You don't need to start from nothing: Claude Code's documentation provides Kubernetes and Compose recipes, along with known issues and troubleshooting.